A reply within 1 hour, nonstop work until resolution or mitigation, and an update every 1-2 hours is the service-level (SLA) expectation for the most severe support tickets. These involve a downed production system, lost or corrupted data, a security breach, or all or most users being affected. Signs include a product the customer cannot use at all, data being lost, corrupted or exposed, an ongoing security incident, or a problem that keeps worsening or spreading. The ticket-triage skill in Anthropic's customer-support plugin labels such tickets P1, or Critical.